# Designs, slide decks and live artifacts in Claude Desktop v20.3155.1

Claude Desktop v20.3155.1, released on 2026-12-24, changed where design work opens and what artifacts can contain.

The general change concerned Claude Design. Its separate window was removed, and links to Claude Design began to open the Design page in Claude's main window, or in the browser.

Three further changes were for third-party (3P) deployments, and each has its own administrator settings.

First, local Code sessions gained slide decks and designs through the commands `/slides` and `/design`. They are available where `artifactsEnabled` is on together with `artifactsDesignEnabled`, `artifactsSlidesEnabled`, or both. Claude asks before it saves a deck or a design. Once it has saved one, small changes to it within the same session go through without another approval.

Second, artifacts such as slide decks could now hold videos from YouTube, Vimeo, Loom, and Google Drive. The videos load straight from each site. An administrator turns them off by setting `artifactsEmbeddedVideosEnabled` to `false`. They are already off under HIPAA and with `disableNonessentialServices`, and they are off by default in Claude for Government.

Third, live artifacts, which are web pages that Claude saves, could be given access to devices. The setting is `artifactsDeviceAccessEnabled`, and it is off by default. When it is `true`, a live artifact can ask each person for the camera or the microphone, and it can save what it captures or send it to Claude. On Windows, the camera works only once the app has restarted.